**Troubleshooting: three common frustrations when using Claude for research**

These entries follow the advice of AI Fluency for Scientists, a beta course on Claude Academy.

**Symptom: the answers are generic and could apply to any lab.**
*Likely cause:* the AI has no context about your work, and AIs tend to answer generically in that situation.
*What to do:* give it what it needs to know about your research, your methods and your goals, and make that context persist between sessions. The course covers this under "Give AI the context and goals it needs."

**Symptom: you avoid a task because an AI failed at it before.**
*Likely cause:* your impression may be out of date, since AI can often do today what it failed at the last time you tried.
*What to do:* follow the method of lesson 31, "Find the limit: try something you expect to fail," which takes 5 minutes. Begin a new chat, choose the most capable model in your list, and send the hard task as one short prompt. Add no detail, then see how far the model gets.

**Symptom: a new model has been released and you cannot tell whether it matters for you.**
*Likely cause:* you are relying on public scores, which reveal little about your own tasks.
*What to do:* build a personal benchmark, meaning a repeatable way to measure AI on the work you care about. With it you can tell in minutes whether a new model does your work better. Decide ahead of time how you will act when it does. The course teaches this under "Set benchmarks for the progress that matters to you."